`claudeAiImport.bannerBehavior` controls an optional banner on new tasks that offers history import, the feature that brings earlier sessions and a Claude.ai data export into the app. Claude Desktop v1.28929.0 (2026-08-11) added it for third-party (3P) deployments, with three values:

- `off`: the default.
- `detect`: the banner appears only when earlier sessions are found on the computer.
- `show`: everyone sees the banner until it is dismissed or the history is imported.

History import itself depends on `claudeAiImport.enabled` being `true`.